**Q: A colleague told me the Microsoft 365 connector in Claude Desktop can run fully on the user's own machine if we're on one of the cloud providers. True?**

Your colleague has it right. In the Claude Desktop beta for organizations on AWS, Google Cloud, and Microsoft Foundry, a Microsoft 365 connector can run entirely on the device. Anthropic stated this on June 22, 2026, when it announced that the full desktop app, with chat, Claude Cowork, and Claude Code, was available through those three providers. The on-device statement concerns the connector itself. Inference, where the model generates its responses, goes through the cloud provider that your organization configures.